"Why now", "Contact route", "Signal source" and "Warm path" are columns in the XLSX prospect list of the lead-finder skill, from Anthropic's Small Business plugin. "Why now" holds the signal, meaning the trigger for approaching the company, in one sentence with its date. "Contact route" holds an email, a phone number or the path to find one. "Signal source" records where the trigger came from, with a link where one exists. "Warm path" records a shared customer or connection, if there is any.